A sheet-music archive packages a small conversion program with its cataloging agent's instructions. The developer wants to know where that bundle lands on the archive's server and whether a setup step must mark the program as runnable.

In a self-hosted sandbox for Claude Managed Agents (beta, Claude API and Claude Platform on AWS), each downloaded skill lives at `<workdir>/skills/<name>/`, where `<workdir>` is the worker's working directory. A skill named `score-convert` under `/workspace` is found at `/workspace/skills/score-convert/`. Skills may contain executables, and the agent can run them directly.

Whether an extra step is needed depends on who does the download. The `ant` CLI worker and the SDK workers keep the executable permissions recorded in the skill bundle when they extract it. If the archive fetches skills with its own code, it must set those permissions itself.